# Case Study: Jamf's Performance Review Skill in Claude Cowork

Jamf's performance review process lives in a spreadsheet with seven competency facets and branching logic by level and role. Anthropic's guide "Deploying Claude across your organization" describes the structure as one that makes perfect sense to the HR team and to almost nobody else, and it says the usual way to make such a thing usable is a quarter of engineering time and a custom internal app.

Jamf built a Claude Cowork skill instead. The skill turns the spreadsheet into a guided, interactive experience: it asks the manager the right questions, applies the right rubric for the role, and produces the review.

Matt Benyo, Director of AI Initiatives at Jamf, described the result: "What would have required a team of engineers building a custom React app, Claude Cowork delivered in 45 minutes. And it's more adaptive than anything we would have built."

The guide uses the story to illustrate the jump from Level 1, a real deliverable that Claude produces against actual files and systems, to Level 2, where the workflow is encoded as a skill. It attributes the 45-minute build to preparation. Jamf's HR team had run the reviews by hand against the spreadsheet enough times to know exactly what "good" looked like. The workflow was already proven, and the skill made it repeatable.

The same guide makes a broader claim about encoding know-how. Among its pilot categories, it says that expertise-dependent but process-driven work pays back the most, and its examples are business reviews, specialized recruiting screens and product briefs. A team's best people are the only ones who do such work well, because they carry an unwritten process, and a skill passes that process to the whole team.